**Set `CLAUDE_CODE_ATTRIBUTION_HEADER=0`. Still seeing the attribution block on some Claude Code requests. Bug?**

Probably not, if those are auto mode classifier requests. The variable tells the Claude Code CLI to omit the attribution block it prepends to the system prompt, but classifier requests for auto mode keep the block when two things are true together:

* The requests are headed to `api.anthropic.com`, meaning `ANTHROPIC_BASE_URL` is either unset or names that host, and no third-party provider is selected.
* The credential in use is not an Anthropic profile or federation credential.

Both must hold for the exception to apply, so check your base URL, provider selection, and active credential.